**Q: Already running `enforceAvailableModels` in Claude Code. Do I still need the `env` block with `ANTHROPIC_DEFAULT_SONNET_MODEL`, or is that overkill?**

That depends on whether you care about families or versions. If limiting users to certain model families is enough, such as Sonnet and Haiku, then `enforceAvailableModels` with your `availableModels` allowlist does the job alone, because it extends that list to the Default option.

Add the `env` block when you also need to pin which version a permitted alias resolves to. This block fixes the `sonnet` alias on Sonnet 5:

```json
{
  "env": {
    "ANTHROPIC_DEFAULT_SONNET_MODEL": "claude-sonnet-5"
  }
}
```

Matching variables exist for the `opus`, `haiku` and `fable` aliases: `ANTHROPIC_DEFAULT_OPUS_MODEL`, `ANTHROPIC_DEFAULT_HAIKU_MODEL` and `ANTHROPIC_DEFAULT_FABLE_MODEL`.